**A friend shared a file-renaming artifact with me. I'm on Claude Pro and installed it as an app, but it never asks for full access. Why?**

Your friend's authorship is the likely reason. In the Install as app beta, Claude generally doesn't let an app request full access, the permission to run programs and read, change, or delete your files, in two cases: someone outside your organization wrote part of the app, or Claude can't confirm who made it.

On the Free, Pro, Max, and Ultra plans, "outside your organization" means any user other than you. A friend counts as outside on your Pro plan, even if they wrote only part of the app.